**Numbers copied into a config file a year ago**

An email marketing platform drafts subject lines with the Claude API. Its throttle relies on per-minute figures that a former teammate typed into a config file. Nobody knows whether they are still right, and HTTP 429 errors keep appearing during large campaigns.

The API's response headers answer the question directly. Headers matching `anthropic-ratelimit-*-limit` show your rate limits, and headers matching `anthropic-ratelimit-*-remaining` show the quota left. Both are worth checking when handling a 429, so the Python error handler can log them together:

```python
for name, value in headers.items():
    if name.lower().startswith("anthropic-ratelimit-"):
        print(name, value)
```

Comparing the two sets shows which limit ran out, whether requests, input tokens or output tokens per minute. The `retry-after` header adds the seconds to wait, except on a monthly spend-cap 429, which omits it.